Dana, a freelance translator, adds a glossary tool's connector on claude.ai and expects to land on the tool's login form. A dialog box appears first and asks "How do you want to sign in?"

She sees it because the tool's developer offers Claude as a sign-in option for the connector, a beta feature for remote connectors with a Verified directory listing. The dialog box appears only on the plans and apps that offer the option, and it has two choices. "Continue with Claude" lets Dana sign up or sign back in with her Claude account. "Use a different login" opens the developer's usual login page, which suits another email, Google, or a work sign-in.

If Dana's glossary account uses her agency's work sign-in, she picks "Use a different login". If she is new to the tool, "Continue with Claude" registers her without a separate login.